An operations director sees a partner company assigning tasks to Claude inside Slack threads and wants the same for her team. Her administrator mentions that their organization has Zero Data Retention (ZDR) enabled and asks whether that matters.

It does. The product she saw is Claude Tag, which lets Claude read and post in Slack channels. Claude Tag retains two kinds of data: channel memory and session transcripts. Because of that retention, Claude Tag isn't available to organizations with ZDR enabled, which rules it out for her organization while the setting is on.

ZDR isn't the only such condition. Claude Tag is also unavailable to organizations with a customer-managed encryption (CMEK) policy, and to those with the HIPAA configuration applied to Claude Code (local mode) and Cowork (local mode).